**Q: My dashboard charts look amateurish. Does Claude Code have anything built in for chart design?**

Yes: `/dataviz [request]`, a skill bundled with Claude Code that supplies design guidance for charts, graphs, and dashboards.

```
/dataviz a dashboard of weekly signups by region
```

With it, Claude chooses the chart form that suits the data and assigns color according to role. A bundled script then validates the palette for colorblind safety and contrast, and Claude applies rules for marks, interaction, and accessibility. Expect one follow-up job: the colors come from a brand-neutral placeholder palette, which you swap for your own.